Shared metric definitions, dimensions and table relationships together make up what is called a governed semantic layer, which sits over a connected business database. Claude gets such a layer through Motley AI, a plugin in the Claude marketplace. The plugin's listing states it directly: "Motley gives Claude a governed semantic layer over your connected business database: shared metric definitions, dimensions, and table relationships."